Content-bound approval is a rule of SEP-2640, the Model Context Protocol (MCP) Skills Extension (created 2026-04-23, status Final). When a host application persists a per-skill user approval, it MUST bind it to the skill entry's `resources` set, meaning every `uri` and `digest`, as observed at the moment of approval. If a later entry from `skills/list` or `skills/get` advertises a different set because a file was rotated, added or removed, the host MUST treat the approval as revoked and re-prompt before loading or executing. Polling is not required: changed content fails verification when read, and fetching a changed entry revokes the approval.